**A 4K frame has four times the pixels of a 1080p frame, so I've budgeted four times the Claude tokens. Sound right?**

That overestimates it on both of Claude's resolution tiers, because downsizing caps the count of visual tokens (28×28-pixel patches).

| Frame | Standard tier | High-resolution tier |
| --- | --- | --- |
| 1920x1080 px | 1456x819 px, 1,560 tokens | Not resized, 2,691 tokens |
| 3840x2160 px | 1456x819 px, 1,560 tokens | 2576x1449 px, 4,784 tokens |

On standard-tier models such as Claude Haiku 4.5, the two frames shrink to identical dimensions and use the same 1,560 tokens. On the high-resolution tier (Claude 4.7 and later models, including Claude Opus 5.6), 1080p stays intact while 4K is reduced, so 4K uses less than twice the tokens of 1080p.